Setting an out-of-office reply, adding or deleting an inbox rule, and editing the master list of categories are all mailbox-level changes that Claude can make in Outlook through the Microsoft 365 connector once write tools are enabled. The automatic reply goes through `outlook_set_vacation`. Inbox rules go through `outlook_create_filter` and `outlook_delete_filter`. Creating a category, renaming or recoloring it, and removing it map to `outlook_create_label`, `outlook_update_label`, and `outlook_delete_label`. For a work or school account, the permission these six tools share is `MailboxSettings.ReadWrite`.